The response field `revoked_connection_ids` tells an app whether a call to `https://auth.claude.com/v1/oauth/revoke` really ended a sign-in connection, the lasting link to a user's Claude account in the beta for signing in with Claude. An ended connection is listed by ID:

```json
{
  "revoked_connection_ids": ["ocon_01HV9Z"]
}
```

When the list is empty, the request unlinked nothing, even though the HTTP response was successful. The connection might have ended already, or the token might not meet the sign-in revocation rules. If the link might still be active, unlink it in the Claude Console or have the user unlink on claude.ai.